# Questions and answers: writing PDF files in Python with the research-agent `pdf` skill

These answers describe the examples in the `pdf` skill of the research-agent demo in anthropics/claude-agent-sdk-demos, which uses the libraries pypdf and reportlab to write PDF files.

**How many writers does a pypdf merge need?**
One. A single `PdfWriter()` is created before the loop, each input is opened with `PdfReader`, and `writer.add_page(page)` is called for every page of every input. The combined document is saved with `writer.write(output)`, where `output` is a file opened in `"wb"` mode.

**What changes when splitting into one file per page?**
The writer moves inside the loop. Each page gets a new `PdfWriter()` that holds only that page, and the index from `enumerate` numbers the files starting at `page_1.pdf`.

```python
from pypdf import PdfReader, PdfWriter

reader = PdfReader("input.pdf")
for i, page in enumerate(reader.pages):
    writer = PdfWriter()
    writer.add_page(page)
    with open(f"page_{i+1}.pdf", "wb") as output:
        writer.write(output)
```

**What if there is no existing PDF to copy pages from?**
The skill's basic creation example uses a reportlab canvas. `canvas` is imported from `reportlab.pdfgen` and the page size `letter` from `reportlab.lib.pagesizes`. `c.drawString(x, y, text)` places text, and `c.line(...)` draws a line between two points.

```python
from reportlab.lib.pagesizes import letter
from reportlab.pdfgen import canvas

c = canvas.Canvas("hello.pdf", pagesize=letter)
width, height = letter
c.drawString(100, height - 120, "This is a PDF created with reportlab")
c.line(100, height - 140, 400, height - 140)
c.save()
```

**Do the two libraries save files the same way?**
They differ in these examples. The pypdf code opens the output file itself and passes it to `writer.write`, while the canvas receives its filename at creation and is written with `c.save()`.